A freight broker's quoting service already describes its shipment records in an OpenAPI spec. One developer copies that definition into a Claude API request so that `claude-opus-5-6` returns shipment details in the same shape, and she gets a 400 error.

The feature she is using is structured outputs, which make Claude's response follow a JSON schema sent with the request. It is stable on the Claude API. Such a schema has to meet the structured outputs schema rules, which address four topics: which JSON Schema features are supported, property order, complexity limits, and schema compilation. Unsupported features return a 400 error, so she checks the supported features first.

She removes unsupported features and strips keywords outside JSON Schema, such as OpenAPI's `nullable`. Every object gets `additionalProperties` set to `false`. The result goes in `output_config.format`:

```json
"output_config": {
  "format": {
    "type": "json_schema",
    "schema": {
      "type": "object",
      "properties": {
        "origin": {"type": "string"},
        "destination": {"type": "string"},
        "refrigerated": {"type": "boolean"}
      },
      "required": ["origin", "destination", "refrigerated"],
      "additionalProperties": false
    }
  }
}
```